**`paused_reason` on a Terraform-managed deployment**

`paused_reason` explains why an `anthropic_beta_deployment` has the read-only `status` value `paused`. The API pauses a deployment after a run fails in a way that retries can't repair, for example because its environment or vault was archived or deleted. The Anthropic Terraform provider reports the pause, but Terraform won't resume the deployment. Correct the cause first, then unpause the deployment yourself.

```hcl
anthropic_beta_deployment.nightly.paused_reason
```